**Q: All our telemetry goes through Cribl Stream. Can Claude's audit data join that pipeline, and does it work for Platform as well as Enterprise?**

Yes on both counts. The Cribl integration uses the Claude Compliance API, which exposes Claude activity to security and observability platforms, to ingest audit activity from Claude Enterprise and Claude Platform into Cribl Stream over HTTPS as a first-class telemetry stream. It pulls user activities including authentication, chat interactions, file uploads, and administrative actions. You can then normalize, enrich, mask, and route that data alongside the rest of your observability and security pipelines. One limit applies to Claude Platform: the Compliance API provides activity feed events there, but not conversation content such as prompts and model responses. The Cribl setup guide covers configuration.